A settings screen in a comic-book scripting tool lets writers choose their Claude model from a dropdown. The developer is adding a switch that condenses long chats automatically and needs to know which newer entries can offer it.

The switch maps to threshold compaction, a beta Messages API feature (header `compact-2026-01-12`, edit type `compact_20260112`) that summarizes older context at a token threshold. Besides several 4-series models, it supports:

- Fable: `claude-fable-5`, `claude-fable-5-1`, `claude-fable-5-2`
- Mythos: `claude-mythos-5`, `claude-mythos-5-1`, `claude-mythos-5-2`, `claude-mythos-preview`
- Opus: `claude-opus-5`, `claude-opus-5-5`, `claude-opus-5-6`
- Sonnet: `claude-sonnet-5`, `claude-sonnet-5-5`, `claude-sonnet-5-6`
- Haiku: `claude-haiku-5-5`

When a writer picks Claude Opus 5.6, the tool should set `max_tokens` to at least 16,000, because that model writes long summaries and the limit caps them.